**How long files from code execution and file creation stay downloadable**

Code execution and file creation lets Claude generate Excel spreadsheets, PowerPoint presentations, Word documents and PDFs during a chat in the Claude apps. The files it produces remain available for download throughout the conversation. If Claude builds a spreadsheet early in a chat and you then move on to a memo and a presentation, the spreadsheet can still be downloaded later in that same chat.